Opening https://claude.dev/champion-kit/ on claude.dev brings up the playbook for engineers who advocate Claude Code inside their organization. A reader who starts from the Claude Code docs can get there through https://code.claude.com/docs/en/champion-kit, a short page that points onward to claude.dev. Both routes lead to the same resource, named the Champion kit.